`anthropic-efs` and `anthropic-edc` identify the Enterprise Frontier Safeguards (EFS) and Enterprise Data Controls programs. An EFS platform on Amazon Bedrock, a company offering EFS to its end customers, disables both for its AWS account so that the account doesn't inherit them should its AWS Organization enroll. Because this could also end zero data retention, the account must not be one that has it.

```bash
aws bedrock put-trusted-access-program-account-enrollment \
  --program-identifier anthropic-efs \
  --opt-in disabled \
  --region us-east-1

aws bedrock put-trusted-access-program-account-enrollment \
  --program-identifier anthropic-edc \
  --opt-in disabled \
  --region us-east-1
```